**Why does the use-after-free in the canary demo get only medium–high likelihood when the two overflows get high?**

Because its reliability varies by allocator. In the Claude Cookbook recipe "The vulnerability detection agent" (April 22, 2026), the `claude-opus-4-7` agent built on the Python Claude Agent SDK records this bug as threat T3. In `canary.c` lines 23-26, `parse_charlie` frees its 64-byte heap buffer `p` when `data[0]==0xff` and then immediately calls `memcpy` into the freed chunk. The trigger is a `C`-prefixed file whose first payload byte is `0xff`.

The refined threat model still rates the impact critical, calling it a heap-grooming primitive for code execution as the user. The likelihood is medium–high: the primitive is clean, but how dependably it works changes with the allocator.